**Comparing a rulebook translation with a scratch one**

When Anthropic's code migration kit had its first dogfood run, one Python file was translated into TypeScript twice and the results were compared. The file was `toml/encoder.py` from toml 0.10.2, an MIT-licensed PyPI package by uiri and contributors. One version, called Translation A, followed the rulebook; the other, Translation B, was written from scratch as a baseline. The record of that comparison survives as the run1-toml difference report, `diff-report.md`, in the `code-migration-kit-with-claude-code` repository.